**Q: I thought the Claude Code VS Code extension could only archive sessions. Is there really no way to delete one?**

Deleting is possible, with two requirements: the **New Look** setting must be on, and you need Claude Code v2.1.339 or later. In the sessions list, which the Claude icon in the Activity Bar opens, right-click the session and select **Delete...**. This works only on a session that isn't open in a chat.

Be sure before you do it, because a delete can't be undone. If you might want the conversation again, archive it instead. An archived session can be restored with **Unarchive session**, although automatic cleanup still deletes archived sessions.